**Q: I've been making streaming Messages API calls for a while, and a teammate told me that on Claude Opus 5.6 nothing streams anymore and the whole reply lands in one piece. Is that true?**

No, your teammate has it partly wrong. Response text still streams on Claude Opus 5.6, and the same holds for Claude Sonnet 5.6. What stopped streaming on these two models is the thinking summary, meaning the summary of Claude's thinking. Each summary now arrives all at once, at the moment its thinking block finishes. Anthropic described the timing in its Dec 21, 2026 changelog entry: "Each summary arrives when its thinking block finishes, and response text still streams."